Halfway through a Claude Code session, Nadia, a backend engineer, wants to bring one of her plugins to a newer version. She can't remember which slash subcommands exist or how to spell out which plugin she means.

Typing `/plugin help` prints the list of `/plugin` subcommands inline; it requires Claude Code v2.1.337 or later. She won't be updating from there, though. Subcommands that `/plugin` doesn't offer, such as `update`, run as `claude plugin` in the shell, where `claude plugin update --help` shows the options.

Wherever a `/plugin` command takes a `<plugin>` argument, she can give either the plugin's `name` or the qualified `name@marketplace`, where a marketplace is the source the plugin is installed from:

```text
/plugin configure formatter
/plugin configure formatter@your-marketplace
```